An engineer spent weeks building an elaborate scaffold around an AI agent, and it works. His tech lead now suggests rebuilding it from scratch, and he resists because he is proud of what he made.

DoorDash has tried to change this reflex, according to co-founder and CTO Andy Fang in Anthropic's Office Hours interview with Boris Cherny. He said the company has tried to get teams to accept that "it's okay to throw away your idea." He recognized why that is difficult: engineers sometimes have a really strong affinity for something they have built that works.

Fang's reason was the pace of change in model capabilities. Whether the thing in question is a personal setup or an agent under construction, he said, people have to reimagine how they build it because capabilities are changing so fast. That argument supports the tech lead's proposal.